**Getting a gradable answer out of a long Claude research run**

A grader needs one short answer, while a research agent needs room to plan and search. The Claude Cookbook's agentic search harness for the Messages API, published June 25, 2026, gets both from its user prompt. Claude is told that its plan may be as long as necessary and that running many searches is fine. It is then asked to finish with a short, concise answer, using commas between items when several answers are expected. The question arrives wrapped in `<question>` tags, and the final answer goes in `<result>` tags for extraction.